**Letting sandboxed package managers find their configuration on Windows**

For Gradle, Maven, NuGet, pip, npm and git to locate their settings, private-feed sign-in included, and for profile-installed tools to launch, a sandboxed command needs to read some of the user's profile. It does not need the desktop, downloads, documents, projects or the `AppData` of unrelated applications, and those stay closed, while listed credential stores are denied outright. What opens up are package-manager configuration files and tool directories like `.nuget`, `go`, `AppData\Roaming\npm` and `AppData\Local\Programs`. Anthropic Sandbox Runtime (srt) sets this up when its Windows (alpha) sandbox is installed.